**Q: Our GC likes having one global template, so we were going to paste the at-will paragraph into our overseas offers too. It can't hurt, can it?**

The hiring-review skill in Anthropic's employment-legal plugin takes the view that it can. Its instruction to Claude is: "Never recommend adding at-will language to a non-US offer letter." At-will means either party can terminate without cause or notice, and the skill says the concept does not exist outside the US. It gives three reasons for the rule. The language is legally meaningless there. It can conflict with mandatory statutory terms. It also signals to the employee's lawyer that the employer didn't understand the jurisdiction. For non-US letters, the skill checks items such as notice periods and probation terms instead.